**Q: Our permission hook returns `updatedPermissions` to add allow rules, and since updating, a few of those rules seem to be ignored. I assumed Claude Code applied whatever we sent back.**

It doesn't apply every allow rule. Claude Code 2.1.359 (January 5, 2027) changed how it handles `updatedPermissions` so that it skips an allow rule when two things are both true: the rule has no `ruleContent`, and it carries fields that Claude Code doesn't recognize. The change covered all three places `updatedPermissions` can come from: hooks, SDK hosts, and the tool you pass with `--permission-prompt-tool`. Look at the rules that aren't taking effect. If they lack `ruleContent` and include unrecognized fields, they match the skip condition.